**Q: What does Brex's /submit-pr command do?**

The `/submit-pr` command is a custom command that Brex created for Claude Code, Anthropic's agentic coding solution. Before executing, it fetches git status, recent changes and related PR (pull request) information. It is one example of Brex's context-aware commands, which are custom commands its teams created to load relevant context automatically. Anthropic's October 2025 article on Brex names these commands among the best practices that teams developed and that became standard as Claude Code adoption spread across the company.